# Questions and answers on the k12-lesson-differentiation math reference

Anthropic's `k12-lesson-differentiation` skill adapts an existing lesson into three tiers, Below, At and Above. These answers cover parts of the math rules it gives Claude.

**Can a Below-tier worksheet teach students to spot signal words?**
No. Rule R4 bans keyword strategies, and its example is "Look for 'together' — that means combining". The stated reason is that such strategies undermine standards that test against shortcuts.

**Are hints allowed if they point to the answer?**
They are never allowed. R4 requires that a scaffold support the student's thinking without revealing the answer.

**Which visual model suits proportional relationships or linear functions?**
The primary model is a table of values or a coordinate graph.

**What about equations?**
Algebraic structure and equation reasoning are paired with an equation balance model or a variable representation.

**And geometry?**
Geometric relationships get a labeled diagram with annotated parts.

**Is a student placed in the Below tier there permanently?**
The teacher plan must say otherwise. It has to contain flexible-grouping language, which ties each tier assignment to evidence from the particular lesson being taught. Assignments are explicitly revisable after the formative check, which is a tiered exit ticket or a mid-lesson prompt. The skill does not treat tiers as static ability tracks.